**Q: Which scopes did Zoom Whiteboard MCP advertise?**

Three, according to the Whiteboard MCP reference in the Zoom plugin, a partner-built plugin in Anthropic's knowledge-work-plugins repository. The plugin reports that the protected-resource metadata for Zoom Whiteboard MCP advertised these scopes:

```
whiteboard:write:whiteboard
whiteboard:read:list_whiteboards
whiteboard:read:whiteboard
```

One of the three is a write scope and two are read scopes. The plugin calls them the supported scope families advertised by Whiteboard MCP, and it records them in the same reference file as the tool catalog for the endpoint `https://mcp-us.zoom.us/mcp/whiteboard/streamable`.